If a click fails and the application types anyway, the text does not go to the element that click was meant to focus. Dependencies of that kind are usual when Claude's computer use toolset (`computer_toolset_20260801`) returns multiple `tool_use` blocks in one response. The application therefore executes one block at a time, following their position in `content`, and runs nothing further once an action fails, though it still answers every block. This run-in-order, stop-at-first-failure rule governs what the Claude API calls a batch action.